Claude Science, which runs inside Claude, supports several kinds of teamwork. A person can share an analysis with teammates, write up results together with them, and give a lab the same projects, skills, and plugins to build on. On Team and Enterprise plans, not every kind of sharing is necessarily available, because an Owner of the organization controls which kinds are turned on.